**Close reading: the electric vehicle questions in a Claude insurance chat**

One stretch of the car insurance example in Anthropic's customer support guide shows both why Claude suits support work and what the developer must supply.

The stretch sits in the middle of the chat. Claude has already greeted the customer warmly, and the customer now asks about insuring a new electric car, then about needs unique to electric vehicles. Claude gives accurate, informative answers and links to sources. Later turns include redirecting questions unrelated to insurance or cars, a quote obtained through the quote generation API tool, follow-up answers, guidance on next steps in the insurance process, and the close.

Answering here is a synthesis problem. A human agent might need time to research or consult multiple sources, whereas Claude can quickly retrieve, process and combine information from vast knowledge bases. A need for this kind of speed is one indicator for automating portions of support with a large language model (LLM) such as Claude.

It is also a conversation problem, because each question builds on the one before. For teams that prioritize natural, nuanced exchanges, the guide credits Claude's language understanding with context-aware conversations that feel more human-like than chats with other LLMs.

The material itself still has to reach Claude. Providing electric vehicle coverage information requires that the necessary information be in Claude's context, which might make a RAG (retrieval-augmented generation) integration necessary. Coverage information belongs to the "product information" task, which also includes answering questions on unique electric vehicle insurance needs, answering follow-ups about the quote or insurance details, and offering source links when appropriate.